**I assumed image limits cover only what my users upload. Are tool-generated charts in the history exempt?**

They aren't exempt. Suppose you use the MCP connector (beta) on the Claude Messages API with the `mcp-client-2026-11-21` header, and a tool on a Model Context Protocol (MCP) server returns a chart. That chart arrives as an `image` block within an `mcp_tool_result` block. To carry on the conversation, you send the assistant message back unchanged, so the chart becomes part of your next request.

Any image sent back this way counts toward that request's image limits. In a long session where the tool draws something on many turns, count those returned images when you check a request against the limits.